A plugin skill in Claude Cowork, such as `/tech-debt` from the Engineering plugin, is a starting point. Users can customize it with their own practices and expertise, or save the work they have just done as a skill of their own. One prompt covers both routes:

```
Make what we've done in this task so far into a skill, or edit the /tech-debt skill with my feedback.
```

After a few minutes of conversation, the skill runs with the user's standards from then on.